A freelance web developer has three kinds of notes for Claude Code: some for her client's whole team, some only for herself on this project, and some for every project she touches. She is unsure where each belongs.

The claude-md-improver skill, in the CLAUDE.md Management plugin of anthropics/claude-plugins-official, lists five types of CLAUDE.md context file:

| Type | Location | Purpose |
|---|---|---|
| Project root | `./CLAUDE.md` | Primary project context, checked into git and shared with the team |
| Local overrides | `./.claude.local.md` | Personal/local settings, gitignored and not shared |
| Global defaults | `~/.claude/CLAUDE.md` | User-wide defaults across all projects |
| Package-specific | `./packages/*/CLAUDE.md` | Module-level context in monorepos |
| Subdirectory | Any nested location | Feature- or domain-specific context |

Her team notes fit `./CLAUDE.md`, her personal settings fit `./.claude.local.md`, and her cross-project defaults fit `~/.claude/CLAUDE.md`.